`directory@anthropic.com` is the address to email when a plugin submission made through the earlier Claude Console form has no **Withdraw** button. The email asks for the submission to be moved to the developer portal of Anthropic's directory (claude.ai/directory/manage), and it replaces starting a new submission there. If a draft for the same repository and folder is already saved in the portal, delete that draft first.